Lena, a data engineer on her first day, signs in to Claude Code and notices something odd. The commands her company blocks are already blocked, yet the session isn't on the model the company chose.

This is expected on a first launch without cached server-managed settings, the policy that Owners on Team and Enterprise plans set in the claude.ai console. Claude Code waits up to five seconds for the fetch when a developer signs in at startup. If the settings arrive in time and need no security approval, their allow, ask and deny rules apply as soon as the session opens. That session doesn't use the managed `model` setting, and it can start in a mode other than the managed `permissions.defaultMode`.

Because `model` applies only at startup and later launches use the cached settings, Lena can restart Claude Code to pick it up.